# Decision guide: mod, settings hook, skill, or MCP server in Claude Code?

Claude Code offers four extension types that overlap. Go through these questions in order.

**Does the feature need to appear in the interface?**
Write a mod. Settings hooks, skills, and MCP servers cannot draw in Claude Code's interface, and a mod can. A mod is a set of JavaScript or TypeScript functions in a plugin, called by Claude Code inside its own process. Its reach covers tool calls, prompts, commands, turns, and what the interface draws. It fits a pane, a band above the prompt, a custom command, or an event you want rewritten.

**Do you already have a script that should block, allow, or log an event?**
Use a settings hook. It is a shell command, HTTP request, or prompt that Claude Code runs on a lifecycle event, and you write it as a script plus an entry in `settings.json`. It can decide whether a tool call or prompt goes ahead, alter a tool call's arguments and result, and add context for Claude.

**Do you keep pasting the same instructions into chat?**
Write a skill. A skill is a `SKILL.md` file of Markdown instructions that Claude reads, and it changes what Claude knows and does.

**Does Claude need to reach an external system?**
Use an MCP server. It is an external process or service, written in any language, that gives Claude tools. What it changes is which tools Claude has.

**Did you answer yes more than once?**
You don't have to pick just one. A single plugin can hold all four types, so a mod can ship in the same plugin as a skill and an MCP server.